**Q: A workspace named "Claude Code" appeared in our Claude Console, and none of us made it. I also tried to generate an API key in it for a script and couldn't. What is this?**

It's created automatically. The workspace is added to your Console organization the first time a member signs in and Claude Code generates an API key on their behalf, so one of your colleagues triggered it by signing in.

Being unable to make a key there is by design, too. The "Claude Code" workspace is reserved for Claude Code's own authentication and usage, and you can't create API keys for it yourself, so your script can't get a key from that workspace.